Scrolling through the failures of a sports-statistics bot on the Claude API, a developer finds `12,500` rejected against an expected `12500`, and "He scored 4 goals." rejected against `4`. The answers are right; the string comparison is too strict.

Exact-match and substring graders, the scoring functions that compare output text with an expected answer, can be overly rigid. The usual culprits are whitespace, casing, `4` vs `4.0`, markdown fences, units, thousands separators and a sentence wrapped around the answer. Two fixes work: normalise both sides, so the model output and the expected value get the same cleanup before comparison, or accept a small set of equivalent forms. For this bot, stripping thousands separators from both strings resolves the first case, and allowing for the surrounding sentence resolves the second.